Leftover disks worry the developer of a genealogy-research tool, who is sketching a nightly script to sweep up whatever old sandboxes leave behind. The tool runs self-hosted Claude Managed Agents on Google Kubernetes Engine (GKE) and is finishing its move from Agent Sandbox `v1alpha1` to `v1beta1`.

Step 6 addresses this by updating owner references, so that deleted sandboxes don't leave volumes and Secrets behind. It runs in each environment's namespace:

```bash
for object in $(kubectl -n cma get pvc,secrets,pods,services -o jsonpath='{range .items[?(@.metadata.ownerReferences[0].apiVersion=="agents.x-k8s.io/v1alpha1")]}{.kind}/{.metadata.name} {end}'); do
  kubectl -n cma patch "$object" --type=json -p '[{"op":"replace","path":"/metadata/ownerReferences/0/apiVersion","value":"agents.x-k8s.io/v1beta1"}]'
done
```

An admission policy may refuse the Secret edits. The developer then omits `secrets,` from the loop and, whenever a sandbox from before the move is deleted, deletes the Secrets whose names start with `<sandbox-name>-nonce`. Otherwise that session can't get a new sandbox.